A streak kept in an iOS Home Screen widget can vanish after a move to a new device, after the Claude app is deleted, or after the widget or its artifact is deleted. The same loss follows a sign-out or the end of a session, whether the session expired or was ended with Log out of all devices. All of these erase the entered data of a widget made by Claude, a beta feature of the Pro, Max, and Ultra plans.